Otter.ai appears in the Claude marketplace under the tagline "Unlock your meeting intelligence". The listing covers Otter's MCP Server, which integrates with Otter.ai's meeting intelligence platform. Through that integration, users can do three kinds of things with their meetings: search meeting transcripts, retrieve conversation records, and extract insights.